**The session is `idle`, yet the update is rejected**

A status of `idle` is required for changing a session's tools or MCP servers in Claude Managed Agents (beta), but it is not always sufficient. When such a request comes back with a 400 error, check for a workflow run that has not ended. Paused runs block the update too, and interrupting the session leaves them open. Either let all the runs finish, or tell the agent to stop its runs by sending it a `user.message`, and retry the update once none is open.